**Q: We disabled every kind of SSH forwarding on our servers. I figured Claude Desktop's remote sessions must tunnel a port, so do I have to turn forwarding back on?**

On the session's host, no. For Claude Desktop SSH remote sessions, the SSH server on the machine where the Claude Code engine runs doesn't need to allow TCP, Unix socket, agent, or X11 forwarding. All four can stay off.

Jump hosts are the exception. If devices reach the session's host through a `ProxyJump` host, that intermediate machine must allow TCP forwarding to the SSH port of the session's host. With forwarding disabled everywhere, the jump host is the one whose setting you need to change.